**Q: I've been estimating for years, and I've got a past job logged as 25 hours total for 200 pieces. Why won't quote-build scale that down for a 50-piece price break?**

Nobody knows how much of the 25 hours was setup, so the job does not work out to 0.125 h/pc at a quantity of 50. The `quote-build` skill in Claude for Manufacturing keeps setup, a cost per job, separate from run, a cost per piece, at every rung of its hours ladder. A record that gives only a lumped total has an unknown split; the skill states that and never re-amortizes the total. For quantity-break arithmetic it uses the highest rung that does carry a setup/run split, and it shows your lumped figure beside that at the quantity it came from, 200 pieces.